During a code review of a gym-booking service's authorization server, Priya deletes a rule that accepts callback addresses on the hostname `localhost`. She points out that RFC 8252 section 8.3 discourages that name, and she keeps only the rules for numeric loopback addresses. The server handles sign-in for the team's Claude connector.

The rule should go back in. Priya is right about the RFC, but Claude Code declares `localhost` in its Client ID Metadata Document (CIMD), the document that the authorization server fetches from the `client_id` URL to read the client's allowed `redirect_uris`. An authorization server for a Claude connector should therefore accept `http://localhost/…` for compatibility.

The match must also ignore the port, just as it does for `http://127.0.0.1/…` and `http://[::1]/…`. Claude Code is a native client that binds an ephemeral port at runtime, so the port in its `redirect_uri` can't be known ahead of time.